The inventory program at a furniture warehouse is an old desktop application that has only windows and buttons. The operations developer wants Claude to work in that program directly, and a tool for web pages would not reach it.

For driving a desktop, the Anthropic Python SDK provides the computer toolset. The developer writes a subclass of `BetaAbstractComputerToolset20260801`; an async twin of the class exists for asynchronous code. The separate browser toolset is meant for a real browser.

Before the first run, he needs to look at the computer toolset's options and result types, its coordinate scaling, its image-size limit, and how to run one safely. The toolset must also be in place when he creates the runner with `client.beta.messages.tool_runner()`, the beta loop that calls tools automatically, because `runner.add_tools()` and `runner.remove_tools()` don't handle runnable toolsets.